# Handoff memo: taking over our Claude API OpenTelemetry setup

Priya, you now own trace export from the Claude API. Our spans travel to the observability platform through a *destination*, the Claude Console entry that holds the platform's OTLP endpoint and authentication. Here is what you need to know.

**Ask for the admin role.** With the developer role in our Console organization you can look at destinations, but adding or changing one takes the admin role. If you work in a Claude Platform on AWS organization, start from the AWS Console to sign in.

**Creating a destination.** Go to https://platform.claude.com/settings/opentelemetry, the organization's OpenTelemetry settings page, and click **Add destination**. Fill in the form, then click **Add destination** again to save. **Name** is optional; something like "Acme's observability platform" works.

**The API key isn't readable in the Console.** It sits in **Request headers**, the headers that the API sends with each request to the endpoint. The Console doesn't reveal header values after a save, so you can't copy the key from there. When you enter credentials yourself, place them only in header values.

**Verifying a new destination takes two checks.**

1. After you save, the destination's page opens. Click **Send test**. The resulting message either says that the destination received the test span or explains how the delivery failed.
2. Open the observability platform and confirm that a span named `anthropic.test` arrived.